**⋮ > Download Transcript** in Claude for M365, Anthropic's Office add-in, saves a conversation to a file so that the user has a record of it outside the add-in's storage. Two limits apply. The add-in can't load the file back in, so it serves as a record and not as a way to restore a chat. For a long conversation, the file can also contain summaries in place of some of the earlier messages.